More creative coding experiences, more powerful large language model (LLM) abilities and community features are the areas in which one Claude customer says it is leading the way. The claim comes from Peter Szalontay, Co-Founder & CEO of Lazy AI, as quoted in an Anthropic case study. He also asserted that Lazy AI had made creating and deploying full-stack web applications possible for anyone.